**Pre-launch checklist: Claude structured outputs across several clouds**

Use this list before shipping a product that depends on structured outputs, the Claude Platform feature in which a JSON schema sent with the request sets the format of Claude's response. It suits teams whose customers run on different clouds and on different model IDs.

**1. Match each deployment to a supported platform.** The feature has stable status on all seven of these:

- [ ] Claude API
- [ ] Claude Platform on AWS
- [ ] Amazon Bedrock
- [ ] Amazon Bedrock (bedrock-runtime)
- [ ] Claude Models on Google Cloud (Anthropic managed)
- [ ] Claude Models on Google Cloud (Google managed)
- [ ] Microsoft Foundry

Three of the entries are AWS routes and two are Google Cloud offerings, so record which one each deployment uses.

**2. Check deployments still on 4-series models.** Six IDs from that series support structured outputs. The four Opus IDs are `claude-opus-4-8`, `claude-opus-4-7`, `claude-opus-4-6` and `claude-opus-4-5-20251101`. The remaining two are `claude-sonnet-4-6` and `claude-haiku-4-5-20251001`. Both 4.5 entries end in a date, so compare the whole string against your configuration.

**3. Check deployments on Mythos or Fable models.** The supported Mythos IDs are `claude-mythos-preview`, `claude-mythos-5`, `claude-mythos-5-1` and `claude-mythos-5-2`. The supported Fable IDs are `claude-fable-5`, `claude-fable-5-1` and `claude-fable-5-2`.

**4. Confirm model and platform together.** Model support and platform support are two separate lists. Passing steps 1 through 3 shows that the feature supports the model and is stable on the platform, and a separate check is needed to learn whether that model is offered on that platform.